The support-desk example plan in Anthropic's single-agent-loop-kit repository (audit date 2026-10-08) listed three changes to follow the returns fold, each to be compared with the last kept variant. Variant `v2` folds `orders` and `shipping` together in one change, as both are thin and read-only with 3 tools in total. Variant `v3` folds `account`. Variant `v4` calls `diagnostics` as a tool with a structured result. Folding means moving a subagent's work into the main agent.